**Test plan for an integration with the Claude Code Analytics API**

*System under test:* a service that reads Claude Code usage metrics from the Claude Code Analytics API, an Admin API endpoint on the Claude API, and shows daily figures per actor. An actor is a user or an API key.

*Reference request (cURL):*

```bash
curl "https://api.anthropic.com/v1/organizations/usage_report/claude_code?\
starting_at=2025-09-08" \
  -H "anthropic-version: 2026-10-21" \
  -H "x-api-key: $ANTHROPIC_ADMIN_KEY"
```

**T1. Headers.** Capture an outgoing request. Pass if `x-api-key` holds the Admin API key read from `$ANTHROPIC_ADMIN_KEY` and `anthropic-version: 2026-10-21` accompanies it.

**T2. Parameter placement.** Pass if `starting_at`, and `limit` or `page` when used, appear in the query string of the URL.

**T3. Self-identification.** Integrations are encouraged to send a User-Agent so that Anthropic can understand usage patterns. Pass if the header follows the pattern of app name, version and URL, as in `User-Agent: YourApp/1.0.0 (https://example.com)`, with our own values filled in.

**T4. One date per query.** The API aggregates by day, and `starting_at` selects the single day returned. Ask the service for a three-day view. Pass if it queries each of the three dates separately.

**T5. Repeated actors.** A record represents one actor under one combination of `terminal_type`, `customer_type`, `subscription_type` and `is_remote`. Feed the service a fixture in which one email address has two records for the same date, identical in every dimension except that `is_remote` is `true` in one and `false` in the other. Pass if both are kept and the daily figure is their sum. Fail if the second overwrites the first.